`ZoomMtgEmbedded` is the entry point for Component View, the embeddable option of the Zoom Meeting SDK for Web. The Zoom plugin's `zoom-meeting-sdk-web` skill imports it from `@zoom/meetingsdk/embedded` and calls its `createClient()` method to produce a client instance. That client's `init()` and `join()` methods can each be awaited.

```ts
import ZoomMtgEmbedded from '@zoom/meetingsdk/embedded';

const client = ZoomMtgEmbedded.createClient();
```